**Design note: one gateway, several Claude models, one thinking policy**

*Problem.* Our Go gateway routes coding tasks to Claude Opus 4.6, Claude Fable 5.2 or Claude Haiku 4.5. So far it has never set `Thinking` (the Go and C# name for the `thinking` parameter), and behavior differs by route.

*Why it differs.* The omitted parameter has two meanings. Claude 5 and later models and Claude Mythos Preview think by default. All other models, including Claude Opus 4.6 and Claude Haiku 4.5, leave thinking off.

*Decision 1: set the mode for agentic routes.* Complex coding and long agent loops should use adaptive thinking, `thinking: {type: "adaptive"}`, in which Claude judges how much reasoning a request deserves and reasons more on harder queries and at higher effort. Support begins with Claude 4.6 models and includes Claude Mythos Preview, so the gateway applies it on the Opus 4.6 and Fable 5.2 routes.

*Decision 2: parse defensively.* A response can begin with `thinking` blocks. The handler selects blocks by `type` rather than position, and `MaxTokens` includes headroom for thinking.

*Decision 3: do not count on direct answers.* Adaptive thinking lets Claude skip reasoning on easy queries, but the frequency depends on the model. At `high` effort and above, Claude Fable 5.2 and Claude Mythos 5.2 think before almost every reply. For quick tasks on the Fable 5.2 route we lower the effort level. We do not add an "answer directly" line, because in Anthropic's testing such an instruction did not stop that model from thinking at `medium` effort and above.

*Deferred.* A global "thinking off" switch is out of scope, since the ability to disable thinking, and the effort levels at which it works, varies by model.